# Code review: a key report for Google-managed data controls

The Python function below reads the parsed JSON from the Claude API's beta endpoint `GET /v1/user_profiles/{user_profile_id}/providers/google/data_controls`. It reports on `cmek`, the customer-managed encryption key control for Claude on Google Cloud's Agent Platform.

```python
def report(cmek):
    if cmek["type"] == "disabled":
        return
    for region in ["us", "eu", "sg", "global"]:
        status = cmek["status"][region]
        print("in use:", cmek["external_key_ids"][region])
        if status["type"] == "active" and status["error"] is None:
            print("key works")
    print(cmek["retired_keys"])
```

**Direct indexing can raise `KeyError`.** The `external_key_ids` map, which links region codes to External Key IDs (`ekey_...`), omits regions with no key. The `status` map may have no entry for a region that the organization is not offered. Iterate over `cmek["status"].items()` and use `.get()` for the key ID.

**"In use" prints the wrong field.** The map holds the configured key. The key that a region applies now is `effective_external_key_id` in its status. That value is the previous key while a replacement is `pending` or `failed`, and `null` when no key is applied.

**"Key works" is an unsupported conclusion.** On an `active` status, `error` reports why Google Cloud KMS refused the region's latest use of the key, and `null` means only that there is no refusal to report. Print `last_checked_at` as well, the time of the last successful KMS answer for the key, which can be `null`. Keep it separate from `validated_at`, the time the status last became `active`. Both are RFC 3339 timestamps.

**The early return hides data.** A disabled control also has `retired_keys`, the keys that a region has retired, sorted with the earliest `expires_at` first. The `storage` control's `retired_buckets` behaves the same way.